"Find funders and report on grants with Claude for Nonprofits" is a workflow on Claude Academy. It begins with two pieces of preparation: a map of where the organization's records are kept, and a voice guide. After those are created, the workflow follows a nonprofit through two tasks, finding funders and drafting a grant report. It belongs to the Claude for nonprofits collection.